User-created skills is one of two settings needed for members to create skills in Claude and Cowork under the HIPAA configuration for Claude Code (local mode) and Cowork (local mode) on Claude Enterprise. An Owner must turn on both Skills and User-created skills in the "Policy" tab of Organization settings > Plugins & skills. Skill creation is not covered under Anthropic's Business Associate Agreement (BAA). A related feature, Record a skill in Cowork, where Claude watches the screen, is not available at all under the configuration.